A library catalog assistant uses two Claude models, and its developer wants one shared test script that tries every spending level on both. The first draft hardcodes five values and assumes each model accepts them all.

Those values are effort levels, passed as `effort` in `output_config` on the Claude API to set how many tokens Claude spends on a response. The full sweep covers `low`, `medium`, `high`, `xhigh` and `max`, but availability differs by model. Only certain Claude models support `xhigh` and `max`.

Before running the script, the developer should check which models support those two levels and drop any level that a chosen model lacks. If one of the models had neither, its Python loop would iterate over this shorter tuple:

```python
levels = ("low", "medium", "high")
```

Each model then gets its own list and its own results, which also matters because models are calibrated differently for effort.